The coordinator of a community garden tracks plot assignments and planting plans in an outliner. A fellow volunteer mentioned that Claude can work with those notes directly, and the coordinator wants to know what the setup involves before she spends her Saturday morning on it.

Her tool is Roam Research, an outliner-based, networked note-taking tool, and the link to Claude is the Roam Research connector listed on claude.com. Getting started takes three steps. First, she adds the connector; its listing carries an "Add to Claude" link. Second, she signs in to Roam. Third, she picks which graph or graphs Claude should use, a graph being a body of notes with its pages and blocks. The last step matters because Claude works with the graphs that the user selects, so she picks the one with the garden plans.